An output token costs five times as much as an input token on the Claude model reserved for verified organizations: $40 against $8 per million. With the Batch API's 50% discount, those rates become $20 and $4. Prompt caching has its own rates, where writing a million tokens costs $10 for the 5-minute cache or $16 for the 1-hour cache, and reading a million cached tokens costs $0.20. This is the price list of Claude Mythos 5.2.